**Response shape of List Skills**

List Skills (`GET /v1/skills`), a beta endpoint of the Claude API, returns a JSON object with two fields. `data` is an array of `BetaSkill` objects, the type that represents a skill. `next_page` is either a string token for fetching the next page of results or `null` when nothing remains. In this shortened example, each skill shows only two of its fields:

```json
{
  "data": [
    {
      "id": "skill_01JAbcdefghijklmnopqrstuvw",
      "type": "skill"
    }
  ],
  "next_page": "next_page"
}
```